`HTTP 503 Service Unavailable` and `authentication service unavailable` are two tunnel client log messages with the same fix for MCP tunnels in Claude Enterprise: wait for the tunnel client to retry. A new token doesn't help, even though the second message mentions authentication. That differs from `HTTP 401 Unauthorized`, where you do replace the connect token. Tunnels from the research preview fall under this guidance only on release 3.0.0 or later.